# Where the numbers in a Claude API latency proposal come from

A proposal to speed up a Claude API application contains several kinds of figures, and each kind has its own origin. A *lever* is any change meant to shorten a wait.

**Facts about a lever.** Whether a lever is available, which parameters it takes, what limits apply and what it costs are all read from its live documentation page before they are stated. A dollar figure of any kind waits until the live pricing page has been fetched.

**The added cost of a paid lever.** Fast mode, pre-warming, a longer cache duration, keep-alives, hedged requests, concurrent subagents, a larger model and a higher effort level all cost money. The amount one of them would add to today's cost per task is taken from that lever's fetched page.

**The cost of the test itself.** Timed runs are billed. Their expected spend is built from token counts, found in the application's logs or in its code, and priced at current Claude API rates. Precision is not required at first: a figure labeled "estimated" is acceptable.

**When a page will not load.** The failed fetch is reported, and one of two fallbacks applies:

1. A stored reference covers the same facts, as one may for prompt caching. Its facts are used with the label "cached, not verified".
2. No stored reference covers them. The proposal then states no figures for the change and sizes it only as largest, medium or small.

A reader of the finished proposal can therefore tell a live figure from a stored one, and both from a relative size.